An empty memory directory together with memory changes that never sync back points to one thing worth checking first: which worker serves the session. In a self-hosted Claude Managed Agents environment, a cause of finding nothing at `/mnt/memory/<store-name>/` is the `ant` CLI worker, which runs the session anyway without mounting its memory stores. The repair moves tool execution to the SDK. Launch a sandbox per session from the host with `ant beta:worker poll --on-work`, and inside that sandbox call `EnvironmentWorker.handle_item()`.